# Worked example: reading a raised spend limit

An operations engineer notices that the organization's spend limit is higher than last week and queries Claude's Compliance API for update events:

```
GET /v1/compliance/activities?activity_types[]=platform_spend_limit_updated
```

One activity comes back, shown here with several fields (including `actor`) left out:

```json
{
  "type": "platform_spend_limit_updated",
  "previous_limit_usd": 100000,
  "limit_usd": 150000,
  "limit_action": "notify_and_pause",
  "request_source": "admin_api",
  "tagged_spend_limit_id": "spl_01..."
}
```

**What kind of update was it?** The presence of `previous_limit_usd`, `limit_usd` and `limit_action` settles this, because the three fields are set only when the amount changed.

**By how much?** Both thresholds are in USD cents. The earlier one, `previous_limit_usd`, is $1,000 and the later one, `limit_usd`, is $1,500, a rise of $500.

**What happens at the threshold?** `limit_action` names the action taken when the limit is reached. Here it is `notify_and_pause`; the alternative is `notify_only`.

**Where was the change made?** The value `"admin_api"` in `request_source` points to the Admin API. An edit in the Claude Console would show `"console"`, and the remaining possible value is `"unspecified"`. The same optional field exists on `platform_spend_limit_created` and `platform_spend_limit_deleted`.

**Which limit was it?** `tagged_spend_limit_id` is the tagged ID in the form that the Admin API returns, so the engineer can match it against Admin API data. Updated and deleted events may also include `spend_limit_id`, which identifies the limit by UUID. Both identifiers are optional, so matching code should check that the one it relies on is present.